One million agent executions in seven weeks is the headline figure of Anthropic's case study on Zendesk. The count started at zero when early access opened. The agents in question are ones that companies create themselves to handle service work particular to their own business, and Claude powers them. The tool for creating them comes from Zendesk, a large software company in North America whose AI serves both customer and employee service.